To see an organization's spend limit increase requests with the newest at the top, a Claude API client sends a GET call to the collection path:

```
GET /v1/organizations/spend_limit_increase_requests
```

Results come back ordered from the most recent request to the oldest. The Claude API reference names this operation List Spend Limit Increase Requests, one of four endpoints in the Increase Requests resource.